Per-user Zoom tokens have to be kept somewhere, and in one multi-tenant design they sit in the SaaS app's own database. That app stands between the user's browser on one side and Zoom on the other, where the flow passes through Zoom OAuth before reaching the Zoom APIs. This browser, app, OAuth, API sequence is the architecture given by the partner-built Zoom plugin in Anthropic's knowledge-work-plugins repository, in its guide "Building a SaaS App with Zoom OAuth Integration".